**Blocking one domain under a wide sandbox wildcard**

A wildcard in `allowedDomains` can permit many domains at once for the Claude Code sandbox, including one that should stay off limits. Since April 17, 2026, that domain can be blocked while the broad wildcard remains in place. Claude Code 2.1.113 added the setting that makes such exceptions possible, named `sandbox.network.deniedDomains`.